A marketing agency's weekly report job reads cloud Cowork transcripts, and some sessions listed last week are gone this week. The developer assumed a fixed expiry timer and tries to work out its length.

No default timer exists. Remote session transcripts in the Compliance API, such as Cowork in the cloud, have no default retention period. They can vanish when something they are tied to is deleted. A cloud session that Claude started from a chat is deleted together with that chat, including when the organization's custom conversation retention period is what removes the chat. Deleting a scheduled task likewise deletes the sessions that its runs started.

A deleted session's transcript can't be recovered through the Compliance API, so the agency, a Claude Enterprise organization, should export the transcripts it wants on a regular schedule.